**Q: m5-onboard's `onboard.py` looks hung when it runs in Claude Code's Bash tool. Adding `2>&1` should fix that, right?**

No. The m5-onboard skill (cwc-makers plugin) says `2>&1` is not the fix, because the problem is streaming and not redirection. The Bash tool doesn't stream output back to the assistant until the command exits, and this command runs 2–3 minutes, so the silence looks like a hang before the button prompt reaches the user.

The skill tells Claude never to run it in the foreground. It should launch with `run_in_background: true` and `tee` to a log:

```
python3 scripts/onboard.py --apps buddy 2>&1 | tee /tmp/m5-onboard.log
```

Claude then watches the log with the Monitor tool or periodic `tail` via Read. Users running the script in their own terminal see all output live.